An empty `text` string near the top of a streamed Claude Messages API reply is expected: it belongs to the event that announces a new block, giving its `index` and a `content_block` with no text yet. That event is `content_block_start`.

```
data: {"type":"content_block_start","index":0,"content_block":{"type":"text","text":""}}
```

A client that wants the message ID, which begins with `msg_`, looks one Server-Sent Event earlier. The ID is inside the `message` object, beside `"type":"message"`, and the event carrying it is `message_start`.